A car-wash membership app hands its Claude Haiku 4.5 agent jobs of very different sizes, from rebuilding the renewal flow to fixing whatever a linter just flagged. A home-made counter that forces a review every five turns fits neither.

The advisor tool, a beta Messages API feature (type `advisor_20260301`), lets an executor model consult a stronger one. Anthropic's Haiku coding prompt, intended for predominantly coding or write workloads, ties consults to the shape of the task:

- A task longer than a few steps gets at least two calls, one before committing to an approach and one before declaring done.
- A short reactive task, where freshly read tool output dictates the next action, needs no repeated calls.
- Being stuck triggers a call: recurring errors, an approach that is not converging, or results that don't fit.
- So does considering a change of approach.

The prompt's Hard rule still requires a consult before the first state-changing action.